Dev runs a three-person print shop and finds the same customer listed twice in HubSpot, once with capital letters in her email address and once without. No warning ever appeared, and he wonders how it happened.

The gotchas reference of the `crm-autopilot` skill, part of Anthropic's small-business plugin, describes this trap. It says HubSpot dedupes contacts, meaning it detects duplicates, on exact email match, so `Sarah.Lin@acme.com` and `sarah.lin@acme.com` are treated as distinct. A search for the capitalized form finds no match even though the lowercase contact exists, a new contact gets created, and the owner sees a silent duplicate appear. According to the reference, that destroys the owner's trust in the skill. The skill's remedy is for Claude to lowercase the address before looking it up and to announce any new contact before writing it.